An inventory-forecasting tool for auto-parts distributors has to stay on AWS, where the rest of its stack lives. Its developer prefers a Claude Opus or Claude Sonnet model, and a distributor wants the vendor's team, not Anthropic's, to review what safety monitoring finds.

Enterprise Frontier Safeguards (EFS) provides that review arrangement, and the AWS route matters. Amazon Bedrock (bedrock-runtime) lists just Claude Fable 5.2, Claude Fable 5.1 and Claude Fable 5 for EFS on customer traffic. Claude Platform on AWS lists all models as supported, which makes it the route for a model outside the Fable family. Support there is in beta and goes through the Messages API.

The developer gets Anthropic's approval to offer EFS, then follows the "Setup on other platforms" instructions, which apply to Claude Platform on AWS. The Amazon Bedrock setup steps are separate and belong to Bedrock deployments.